Built-to-order products, bundles and menu items with modifiers are not modelled as variants (records with fixed option values inside a product family) in Claude Commerce Agents, Anthropic's anthropics/commerce-agents repository. The customer's choices travel as request attributes or in the business's own cart extension, and the backend works out the price. Goods priced by measured weight also fall outside the variant model as such: quantity counts whole units, so they should be sold as fixed packs, and those packs may themselves be variants.